**Data retention and Claude Code's default Opus**

Data retention became a requirement of the default Opus model in Claude Code with release 2.1.354, unless the user's organization is confirmed for zero data retention with it. The change concerns which Opus model Claude Code uses by default. For those who want to keep Opus 5.5 instead, the changelog entry gives one remedy, which is to set `ANTHROPIC_DEFAULT_OPUS_MODEL`.